`/login` is the Claude Code command that several authentication messages tell the user to run. `Login expired · Please run /login` reports a login that has expired. `Login reached its time limit · Please run /login` reports one that hit its time limit. `Claude login not accepted · Run /login, then try again` reports a login that was rejected.